**Seeing which Slack channels are set up for Claude Tag**

An organization that wants to know which channels in a given Slack workspace are already set up for Claude Tag gets them with the most recent `created_at` first. The result is not a full channel directory: Slack holds that, so any channel not set up is missing from it. A 404 comes back when the workspace belongs to the organization only by way of a Slack Enterprise Grid and has not yet been set up. The beta Claude Tag API operation that does this is List Slack Channels:

```
GET /v1/organizations/claude_tag/slack_channels
```